**Who controls a given Claude Tag setting**

Someone who wants to change how Claude behaves in Slack first needs to know whether the setting is theirs to change. In Claude Tag, offered on Team and Enterprise plans, some settings are controlled by admins, some by channel members, and some by users. The full inventory, with the controlling group named for each entry, is the Claude Tag settings map. It is the place to check before assuming that a change requires an admin or that a channel member can make it.